Anthropic's guide "Deploying Claude across your organization" lays out a month-by-month framework for scaling Claude Cowork in three phases. Evaluate covers Month 1 and brings champions, the early adopters who lead pilots, to Level 1, where they get familiar with the tool. Pilot covers Months 2-3 and takes those champions to Levels 2-3, where they build and schedule their own skills. Scale covers Months 4-6 and brings the department to Level 4 by provisioning what the champions built as department plugins. The guide notes that each phase has a different audience, motion and success signal.